The Zoom plugin's Android Lifecycle Workflow for the Zoom Meeting SDK opens with app boot plus a permissions precheck. That precheck covers camera, microphone and notifications, each as needed. Only in the second step is the SDK initialized, which the workflow describes as an `InitSDK`-style flow in the Android layer. The Zoom plugin is a partner-built Claude plugin for Zoom integrations in Anthropic's knowledge-work-plugins repository.